So that a new employee's first day is not spent waiting, their tools, laptop or tablet, uniforms, PPE (personal protective equipment) and vehicle are ordered well enough ahead. The hire also needs a named person to report to, someone to shadow during week one, an hour-by-hour plan for day one, and introductions to each person they will work with. Those requirements form the "equipment" and "people and schedule" groups of the onboarding checklist that the hiring-screener skill in Anthropic's Small Business plugin has Claude generate.